Reviewing a pull request, team lead Oren sees that a junior developer made their Model Context Protocol (MCP) client sign itself up automatically with each new authorization server using the RFC 7591 protocol, and implemented nothing else. Oren needs to decide whether that is a sound foundation for connecting to HTTP-based servers.

RFC 7591 is OAuth 2.0 Dynamic Client Registration. Under the MCP authorization specification, version 2026-07-28, authorization servers and MCP clients MAY support it, so the code is permitted. The mechanism is deprecated, however, and is retained for backwards compatibility with authorization servers that do not support OAuth Client ID Metadata Documents.

Oren's review should ask for Client ID Metadata Documents (draft-ietf-oauth-client-id-metadata-document-00), which clients and authorization servers SHOULD support. The Dynamic Client Registration code can remain for authorization servers that lack the newer mechanism.